The Token counting API is a Claude API feature that calculates the total number of tokens in a message before the message is sent to Claude. Anthropic added token counting on November 1, 2024. As of December 17, 2024, the Token counting API is available without a beta header.